The cluster config for a museum audio-guide backend shows every node inside `10.0.0.0/8`. A developer who wants the team's Claude API key to work only from that cluster copies the range, ready to paste it as the trusted network.

That range is private, and IP allowlisting (in beta) takes public addresses only. For each covered request, Anthropic compares the request's public IP address with the organization's list, so the nodes' internal numbering isn't what gets checked.

What belongs on the list is the address or range that the cluster's traffic leaves the network from. The developer should find that outbound public address and have an admin or owner enter it as a single address such as `203.0.113.5` or a CIDR range such as `203.0.113.0/24`. The rule is the same in the Claude Console and in claude.ai for Claude Enterprise.